Before a law school clinic relies on its new setup, the supervising professor gets a chance to check it. Claude restates which supervision style was picked, whether formal queue, flags or lighter-touch, along with its practical meaning, and asks for confirmation. It lists the documents per practice area that `/draft`, the drafting command, can begin from and asks what was left out. It also offers to run through `/ramp` onboarding with the professor in the role of a new student. These checks follow the writing of the clinic's configuration in the cold-start-interview skill of the legal-clinic plugin, in Anthropic's claude-for-legal repository.